**Adding up costs for a batch of prompts in Python**

*Hey, I'm running a list of independent prompts through the Python Claude Agent SDK, one after another with no `resume` or `continue`. I was going to do `total += message.total_cost_usd` on every result. Any reason not to?*

There is: one call can yield more than one result, and each carries the call's running total, so that line overcounts. Keep the last value per call instead:

```python
from claude_agent_sdk import query, ResultMessage

async def main(prompts):
    total_spend = 0.0
    for prompt in prompts:
        call_cost = 0.0
        try:
            async for message in query(prompt=prompt):
                if isinstance(message, ResultMessage) and message.total_cost_usd:
                    call_cost = message.total_cost_usd
        except Exception as error:
            print(f"Call failed: {error}")
        total_spend += call_cost
```

The truthiness check skips both `None` (the field is optional) and a zeroed result from a crash. Placing `total_spend += call_cost` after the try/except counts calls that ended in an error result. The total is a client-side estimate.